"Join Meeting Failed" is the first table in the Meeting SDK troubleshooting guide of the Zoom plugin for Claude, and it covers four errors. "Invalid signature" may mean the JWT (the signature token) is malformed or expired, and the solution is to regenerate the signature server-side. "Meeting not found" suggests an invalid meeting number, so verify that the meeting exists. "Wrong password" suggests a password mismatch, so check the meeting password. "Meeting locked" suggests the host locked the meeting, so contact the host.